The closing checklist in Anthropic's `corporate-legal` plugin (claude-for-legal repository, M&A module) shows what is blocking a closing and the critical path. It initializes from the purchase agreement. After that it updates itself as diligence surfaces consents that are required. The command that runs it is:

```
/corporate-legal:closing-checklist
```